Domain knowledge on spread frameworks and on assessing a bond as rich or cheap is held, within the LSEG Financial Analytics Plugin, in a skill named `bond-relative-value`. Prices, curves and rate shock results come from LSEG's tools for bond pricing, yield curves, credit curves and scenario analysis. The command that calls those tools and refers to that skill is `/analyze-bond-rv`, found in the anthropics/financial-services GitHub repository.